A Claude Team or Enterprise organization that runs shared production automation on the Claude Agent SDK needs billing it can predict. The monthly credit that eligible plan users can claim from June 15, 2026 is a poor fit, since it is scaled to one person's experiments and automations and can't be pooled. The recommended route for such teams is pay-as-you-go billing through Claude Platform with an API key.